**When subagent-started agents ran in the background by default**

On older releases of the Python Agent SDK, a subagent that launched another agent through Claude Code's `Agent` tool did not wait for it, because background running was the default for those nested launches too. Newer releases make the subagent wait by default, except when the launched agent is defined with `background` equal to `True`. The dividing line is Python Agent SDK v0.2.169, the earliest release that shipped with Claude Code v2.1.302 or later bundled.